**Q: Who is responsible for renewing an expired access token on an `mcp_oauth` vault credential, me or Anthropic?**

Anthropic does it, provided the credential's `auth` contains a `refresh` block. In Claude Managed Agents (beta), `mcp_oauth` is the vault credential type for MCP servers using OAuth 2.0. A Slack `refresh` entry inside the Python `auth` dict looks like this:

```python
"refresh": {
    "token_endpoint": "https://slack.com/api/oauth.v2.user.access",
    "client_id": "1234567890.0987654321",
    "scope": "channels:read chat:write",
    "refresh_token": "xoxe-1-...",
    "token_endpoint_auth": {
        "type": "client_secret_post",
        "client_secret": "abc123...",
    },
},
```

Check `refresh.token_endpoint` carefully before creating the credential. Anthropic sends every refresh request to that URL, it must be the token endpoint of the OAuth flow that issued the refresh token, and the field cannot be changed once the credential exists.